**Avoiding a major update for every MCP server**

Moving MCP routing data into URL paths would have pushed a major update onto all existing servers, possibly with two sets of endpoints to cover multiple versions. The alternative asked only minimal changes of clients, and it let load balancers, proxies and WAFs (web application firewalls) handle requests with no body parsing, whatever the server framework. Those gains were judged greater than the extra code some frameworks need, so SEP-2243 (Model Context Protocol, Streamable HTTP, created 2026-02-04) adopted header-based routing. The current specification supersedes that Final proposal where they differ.